**Is there something in the Claude marketplace that will make me a website? I have no coding background and I don't own a domain yet.**

The Wix plugin in the Claude marketplace, listed as "Wix: AI website builder & custom domains", is aimed at this case. It lets you build an entire website and buy a domain directly from the chat. You ask Wix for the website you want and include the functionality you need in the request. According to Wix's listing, you then get a complete, business-ready site that is generated for you in minutes. Both the speed and the "business-ready" description are the listing's own claims about the result.